**Uploading a Skill with an AWS region, key and workspace**

Three environment variables fill in the curl request that uploads a Skill through Claude Platform on AWS. `AWS_REGION` completes the host name, `ANTHROPIC_AWS_API_KEY` supplies the `Authorization: Bearer` value, and `ANTHROPIC_AWS_WORKSPACE_ID` goes in the `anthropic-workspace-id` header.

```bash
curl https://aws-external-anthropic.$AWS_REGION.api.aws/v1/skills \
    -H 'Content-Type: multipart/form-data' \
    -H 'anthropic-version: 2026-10-21' \
    -H "Authorization: Bearer $ANTHROPIC_AWS_API_KEY" \
    -H "anthropic-workspace-id: $ANTHROPIC_AWS_WORKSPACE_ID" \
    -F 'files[]=@/path/to/file'
```

The body is a multipart form with the Skill's files in `files[]`. This is the AWS form of the beta Create Skill operation.